**Q: I'm new to this plugin. If I run `/ip-legal:takedown --send`, what will it walk me through first?**

Send mode is the part of the ip-legal takedown skill, in Anthropic's claude-for-legal repository, that drafts a DMCA §512(c)(3) takedown notice. It opens with four steps, all ahead of any drafting. Step 1 identifies the copyrighted work. Step 2 identifies the infringing material and where it is located. Step 3 is the fair-use gate, where you consider the four fair-use factors; a conclusion of "debatable" or "likely" stops the draft and routes the matter to attorney review. Step 4 establishes the good-faith belief that the use is not authorized by the copyright owner, its agent, or the law.